SWE-bench Pro is a benchmark from Scale AI, described in the 2025 paper "SWE-Bench Pro: Can AI Agents Solve Long-Horizon Software Engineering Tasks?" Anthropic uses it in the cost-optimization measurements it publishes for Claude Platform. The benchmark is public, and models can reproduce parts of its tasks from training, so Anthropic describes a check for recall on it. Anthropic's runs use a 482-problem subset, and the scores are not comparable to the public leaderboard.